Skills over MCP, the beta feature that lets an MCP server deliver skills alongside its tools, has session and model limits, according to Anthropic's November 24, 2026 announcement. It doesn't work in HIPAA sessions. It also doesn't work with Claude Opus 4.7, with Claude Sonnet 4.6, or with older models.